A regional bank's branch-hours chatbot has a Java core and Go, C# and PHP side services. All of them send requests through the SDK's early-access method, a leftover from features the team once opted into. Priyanka wants the ordinary method back when they upgrade models.

`/claude-api migrate`, the model-migration subcommand of the `claude-api` Agent Skill bundled with Claude Code, does this during beta header cleanup. It removes beta headers the target model doesn't require and switches `client.beta.messages.create()` back to `client.messages.create()`. In her four languages the Messages API call changes like this:

```text
Java: client.beta().messages().create()  →  client.messages().create()
Go:   client.Beta.Messages.New()         →  client.Messages.New()
C#:   client.Beta.Messages.Create()      →  client.Messages.Create()
PHP:  $client->beta->messages->create()  →  $client->messages->create()
```